A freelance bookkeeper is preparing a year-end review for a client whose books are in FreshBooks, and she wants to know which standard financial statements Claude could fetch for her.

The FreshBooks connector for Claude provides five accounting report tools. Tools are the named operations that the connector offers to Claude, and these five share the prefix `accounting-reports`:

```
accounting-reports__get_balance_sheet_report
accounting-reports__get_general_ledger_report
accounting-reports__get_profit_and_loss_report
accounting-reports__get_revenue_by_client_report
accounting-reports__get_trial_balance_report
```

By name, they cover the balance sheet, the general ledger, profit and loss, revenue by client and the trial balance. The bookkeeper asks for what she needs in plain language. Because the connector is read-only, retrieving these reports makes no changes to the FreshBooks account.